**Claude Code managed settings on a cloud provider**

Claude Code managed settings are how admins configure Claude Code CLI users who move from Claude Enterprise to a cloud provider. The deployed settings carry the provider variables, pinned models, model limits, and `allowedProviders`. Server-managed settings don't apply on a cloud provider, so the policy is delivered by file, macOS profile, or Windows registry. Separately, developers should pull down their cloud sessions before the migration's cutoff date, and admins send them a developer checklist for that purpose.